Someone who hasn't yet configured the ai-governance-legal practice profile can still get vendor AI terms reviewed by saying "provisional", which runs the review against generic defaults. The other option is to set the profile up first with `/ai-governance-legal:cold-start-interview`, described as a 2-minute step. Claude is told to present this pair of choices whenever the text `[PLACEHOLDER]` remains in the profile, under the instructions of the vendor-ai-review skill in Anthropic's anthropics/claude-for-legal repository.